Setting up the Anthropic-managed version of Claude Models on Google Cloud in Rust means typing the platform's name twice, once in the shell and once in code, with different punctuation each time. On the command line, Anthropic's beta Rust SDK expects a hyphen in the Cargo feature name:

```bash
cargo add anthropic --features google-cloud
```

In the `use` statement, the module takes an underscore:

```rust
use anthropic::platforms::google_cloud;
```

So the feature is `google-cloud`, and the module it goes with is `google_cloud`.